**Q: A project wrapped up, and I want Claude to lose its access in that Slack channel. Is that doable from an API key?**

Yes, with the Claude Tag API and an Enterprise Admin API key holding `write:claude_tag`. Claude Tag is Claude working as a teammate in Slack, and its access comes in Bundles, which are named sets of access such as connectors and repositories. The scope can detach a Bundle, and it can remove the channel.

It can also do the reverse, attaching Bundles and setting up channels. In addition, `write:claude_tag` changes settings and edits a Bundle's instructions, repositories, plugins, credentials, and domains. Add `read:claude_tag` if the script needs to read Bundles or Slack settings first.